The Compose `setup` service and the Helm Job are the two forms of the setup component for MCP tunnels on Claude Platform (research preview). In either form, it authenticates to the Tunnels API by exchanging an OIDC JWT through your federation rule. A failed exchange has the same failure modes as in Workload Identity Federation: subject, audience, issuer, JWKS and lifetime.